# Calling the Zoom Meetings API: The Groundwork

The Zoom plugin is a partner-built Claude plugin in the GitHub repository anthropics/knowledge-work-plugins. It helps with planning, building and debugging Zoom integrations. Its rest-api skill includes an example file titled "Meeting Lifecycle - Complete CRUD with Webhook Integration", which gives working curl and Node.js examples that follow a meeting through Create → Update → Start → End → Delete, with webhook event integration.

Three things must be in place before those examples run. The first is a Server-to-Server OAuth token. The second is a minimum set of scopes, the permissions attached to that token: `meeting:write` and `meeting:read`. The third is the base URL on which every request path is built, `https://api.zoom.us/v2`.

Each request proves its identity with the header `Authorization: Bearer ACCESS_TOKEN`, where the placeholder stands for the token. Requests that carry a JSON body, namely create and update, add a second header, `Content-Type: application/json`.

The first step of the lifecycle brings these pieces together. According to the rest-api skill, a meeting is created by sending `POST https://api.zoom.us/v2/users/me/meetings` with a JSON body that holds fields such as `topic`, `type` and a nested `settings` object:

```bash
curl -X POST "https://api.zoom.us/v2/users/me/meetings" \
  -H "Authorization: Bearer ACCESS_TOKEN" \
  -H "Content-Type: application/json" \
  -d '{
    "topic": "Quick Team Sync",
    "type": 1,
    "settings": {
      "join_before_host": false,
      "waiting_room": true,
      "approval_type": 2
    }
  }'
```

The path `/users/me/meetings` extends the base URL, both headers are present because the call has a body, and `type` set to `1` asks for an instant meeting.